A product marketer has one pitch to send to two people at the same account, the CTO and the VP of Sales, and wonders whether staying on brand means sending identical wording to both. According to the brand-voice-enforcement skill in Tribe AI's Brand Voice plugin for Claude Cowork, it does not. The skill lists ignoring the audience as a common enforcement mistake, because the same voice can sound very different to a CTO versus a VP of Sales.

Tone flexes handle that difference. Voice, the brand's personality, stays constant, while tone flexes along three independent dimensions: formality, energy and technical depth. High technical depth, for instance, uses technical terminology, architecture details and specs, while low technical depth is outcome-focused, with benefits over features and no jargon. The marketer sets these dimensions for each reader and keeps the personality fixed.